**Q: I'm new to GitLab CI. What does the top part of the Claude job look like, and what decides when it runs?**

The quick-setup job for Claude Code for GitLab CI/CD (beta) is named `claude` and runs in a stage called `ai`, on the image `node:24-alpine3.21`. Its opening lines in `.gitlab-ci.yml`, before the `before_script` and `script` parts, are:

```yaml
stages:
  - ai

claude:
  stage: ai
  image: node:24-alpine3.21
  rules:
    - if: '$CI_PIPELINE_SOURCE == "web"'
    - if: '$CI_PIPELINE_SOURCE == "merge_request_event"'
  variables:
    GIT_STRATEGY: fetch
```

The `rules` block controls triggering, here matching the pipeline sources `web` and `merge_request_event`. Adjust the rules to suit how you want the job started: manual runs, merge request events, or web/API triggers when a comment contains `@claude`.